Five stored settings can be lost for good when Terraform first manages a Slack channel that already has Claude Tag set up: `enabled`, `instructions`, `model`, `environment_id` and `guest_policy`. Whichever of them is missing from `settings` is wiped by the first apply, with no mention in the plan. The channel then inherits that setting, and there is no way to get the earlier value back. This is how the Anthropic Terraform provider's `anthropic_beta_claude_tag_slack_channel` resource takes over an existing channel.